A channel in Claude Code is an MCP server that pushes events into a session that is already running. The events can be CI results, chat messages, alerts, webhooks or monitoring events, and Claude can react to them while you are away from the terminal. Delivery depends on the session being open, because events arrive only during that time. For an always-on setup, run Claude in a background process or a persistent terminal. Channels are in research preview.